**Q: Our company deployed Claude Desktop on 3P. Can people still get to the regular version with their own claude.ai login on that laptop?**

Yes, unless an administrator has restricted the device to one deployment mode. Without that restriction, a user can switch between two modes inside the same OS user account. One mode is Claude Desktop on third-party (3P), which works with your organization's configured inference provider. The other is standard Claude Desktop, where users sign in to claude.ai. A separate operating system account isn't needed to move between them. If you want a device to run only one of the two modes, restrict it to a single deployment mode.